**Q: I have a standing reminder for each loop step, and occasionally a one-off event to report, like a crashed shell. Must I merge them into one system message?**

No merging is needed. In the Claude Messages API, several turn-scoped system messages can follow the last user message, and all of them render (the model receives their text), in order. After the `user` message with the tool results, append both:

```json
[
  {
    "role": "system",
    "clear_at": "next_user_message",
    "content": "Request independent reads in one turn."
  },
  {
    "role": "system",
    "clear_at": "next_user_message",
    "content": "The shell exited with status 137."
  }
]
```

The model gets the reminder first and the notice second. Both stop rendering once a later user message exists. Turn-scoped messages are in beta and require the `mid-conversation-system-clear-at-2026-08-21` beta header.